Anthropic's Claude Cowork Product Guide tells users to be specific about the output they want from Claude Cowork, and it names four things to state. The first is format, such as markdown, docx, xlsx or pdf. The second is length, for example one page, three bullets or a full brief. The third is audience, which might be the user's manager, an exec or the user's team. The fourth is tone.